Every pod shows as running after a veterinary clinic chain installs the software meant to let Claude look up appointments on an internal server. The developer still wants proof that a request starting at Anthropic reaches that server.

For MCP tunnels on Claude Platform (research preview) installed with the Anthropic Helm chart, the end-to-end check is a real call. Put a URL of this form in a Managed Agent session or a Messages API request:

```
https://<route>.<your-tunnel-domain>/<path>
```

`<route>` must be one of the keys under `gateway.config.routes` in `values.yaml`. `<path>` is wherever the upstream MCP server serves. If the clinic named its route `appointments` and the server answers at `/mcp`, the address is `https://appointments.<your-tunnel-domain>/mcp`. A team testing first with the sample `hello-mcp` server, whose route key is `echo`, uses `https://echo.<your-tunnel-domain>/mcp`.